Where a Claude Office add-in user lands after a permission mode is blocked depends on which slug the admin denied in `access_policies`. Removing the "Dangerously always allow" button and its "Skip all permissions" mode drops affected users to "Accept all edits"; that is the effect of denying `permission_mode.dangerously_always_allow`. Returning users from both "Accept all edits" and "Skip all permissions" to "Ask before edits", with connector (MCP) "Always allow" choices left alone, is the effect of denying `permission_mode.accept_all_edits`. With both slugs denied, "Skip all permissions" users end up in "Ask before edits".